**How to add a person to a Red Team Access workspace in the Cyber Verification Program**

These steps are for an organization that holds Red Team Access in Anthropic's Cyber Verification Program (CVP) and wants to make someone an Approved User of its Granted Workspace, the workspace covered by the grant.

1. **Confirm the role.** An Approved User must personally perform or directly supervise the work for which the grant was approved.
2. **Count the seats.** The Granted Workspace is capped at twenty-five (25) Approved Users. Leave workload identities out of the count, because they do not use up that number. If all 25 seats are taken, request additional seats in writing; an email is enough.
3. **Check the vetting.** The person must have passed an identity check and, where lawful, a criminal-history check. Contractors are included. In places where local law restricts criminal checks, identity, right-to-work, or employment verification is accepted instead. Government vetting or a clearance also satisfies this step.
4. **Use an organization account.** The sign-in account has to be on your organization's domain. Do not invite a personal or webmail address, since neither is permitted.
5. **Provide a suitable device.** The person may reach the Granted Workspace only from a device that your organization controls and that receives automatic or regularly scheduled operating-system updates. Personal devices are excluded.
6. **Have a named administrator make the change.** Adding members is reserved for named administrators, as are changing roles and creating workload identities or credentials on the Granted Workspace.

Steps 1, 2, 3 and 6 read the same under Specialized Access. That level adds stricter account and device rules, so steps 4 and 5 are not sufficient there.